**`Properties` and `Required` on a C# `InputSchema`**

`Properties` and `Required` are the two members filled in on an `InputSchema` when defining a tool for the Claude C# SDK's tool runner (beta), the helper that runs tools Claude calls. `Properties` is a `Dictionary<string, JsonElement>` mapping each argument name to its JSON schema fragment, built with `JsonSerializer.SerializeToElement`. `Required` lists the argument names that must be supplied. The developer writes this schema explicitly.

```csharp
InputSchema = new InputSchema
{
    Properties = new Dictionary<string, JsonElement>
    {
        ["a"] = JsonSerializer.SerializeToElement(new { type = "number" }),
        ["b"] = JsonSerializer.SerializeToElement(new { type = "number" }),
    },
    Required = ["a", "b"],
},
```